Testing shows an administrator at a law office that the provider returns no review of Claude's actions for one model, and the paralegals need that model every day. The office runs Claude Desktop on third-party inference (3P) with Amazon Bedrock, and February 2027 is close.

The review matters for Auto mode, where a safety check blocks actions it judges risky. Claude Code's built-in check, which covers for a provider that doesn't review, ends on February 16, 2027. If the provider still doesn't review actions for a needed model by then, the administrator should turn off **Allow Auto mode**, the setting stored as `autoModeEnabled`. Doing so takes Auto mode out of both the Claude tab and the Code tab. The change reaches each user only once that user quits and reopens Claude Desktop.